Priya has just started working on Claude Code's built-in plugins. She finds a call that records an analytics event and goes looking for the code that does the recording.

That code lives in another plugin. A mod is a Claude Code plugin whose behaviour is in a hooks module, and the built-in `telemetry` mod provides plugin analytics this way. Its hooks on `telemetry.log` and `telemetry.mark` are what those two events do. It builds them over the nouns (the interfaces on `$`) that its `engine.create` step is handed.

Some engines have no `$.telemetry` of their own. There, the same step adds the noun so the calls exist:

```
{ ...{ telemetry }, ...beneath }
```

Because `beneath` is spread last, an engine's own `telemetry` stands where it has one, and the mod's is added only where there is none.